**Checks to run yourself before requiring customer tokens**

Does your store contain a refresh token for each customer you have linked? Do requests sent with those customers' access tokens succeed? Answer both questions before you disable operator-only authentication, after which a Linked billing customer can be billed only with their own token. In the Claude Platform OAuth beta, neither question is verified for you. The Claude Console looks at nothing beyond a default workspace, `offline_access`, and `billing:attribution` on the app.